**Q: One of our customers has separate production and test accounts with us, and they want only some of their Claude Managed Agents to get in. How do I set them up for grants?**

When you onboard a customer for workload authorization grants (beta, available by request; the JWTs Anthropic sends your token endpoint for an agent), do three things alongside storing their issuer URL.

First, tell them which scopes to request. Second, because this customer has several accounts, give each account an identifier, such as `acme-prod`, that they set as `aud_tenant`. That step applies only where customers can have several accounts. Third, give them a way to decide what their agents may do. They should be able to apply one policy to all of their agents, or narrow access by workspace or agent ID.